A gateway may offer a model ID such as `claude-sonnet-latest`, which begins with `claude-` but which Claude Code does not recognize. Since Claude Code 2.1.325, the context window for unrecognized IDs with that prefix can be set too. The value that controls it is `CLAUDE_CODE_MAX_CONTEXT_TOKENS`, which the release extended to cover these IDs.